**Gmail App Password for the Email Agent Demo**

A Gmail App Password is the 16-character password that Anthropic's Email Agent Demo, a local-only email client built on Claude and the Claude Code SDK, uses in place of the regular Gmail password. With 2-Factor Authentication already enabled, it is generated at myaccount.google.com/apppasswords. Select "Mail" from the dropdown, select your device (or choose "Other" and name it "Email Agent"), and click "Generate". Copy the password immediately, because it will not be shown again.